**Q: We have our own formula for scoring customer health, already coded in Databricks. Do I have to explain the formula to Claude every time?**

No. If the formula exists as a Unity Catalog function, Claude can run it through the Databricks Functions Server connector. Unity Catalog functions are custom Python or SQL functions that your organization has created for specific calculations, data transformations, or calls to external APIs.

Because Claude executes the function your team wrote, the same customer health score is applied consistently from one analysis to the next. The same holds for other proprietary metrics, adjusted calculations, and company-specific logic. When you sign in with your own Databricks account, that account needs permission to use the function in Unity Catalog.